**System messages and tool changes partway through a conversation**

System messages can be added after a Claude Sonnet 5.6 conversation has begun, and the tools can be changed partway through as well. The tool changes are in beta. Both abilities are new to Messages API code that migrates from Claude Sonnet 5, Claude Sonnet 4.6, Claude Sonnet 4.5, Claude Sonnet 4 or Claude Haiku 4.5. Simply dropping a tool from the request counts as an edit to earlier turns, so removal should go through the beta `tool_removal` block.